A genealogy site's developer tries to let Claude read only English help pages by matching `lang=en` in the URL's query, and the rule never fires.

In a Claude Tag domain entry, `path_patterns` holds RE2 regular expressions that are compared with the decoded path, minus the query string. Anything after `?` is out of reach, so the rule has to rely on the path.

Anchoring matters as well, since a pattern can match anywhere in the path. `/docs` matches `/docs`, `/docs-old` and `/private/docs/plan`. `^/docs/` matches paths under `/docs/` but not `/docs` itself. This body for `POST /domains` adds an anchored allow entry:

```json
{
  "match": {"hosts": ["example.com"], "path_patterns": ["^/docs/"]},
  "action": {"type": "allow"}
}
```

The Claude Tag API is in beta and available to Claude Enterprise organizations only.